Austin Lau closed his June 3, 2026 article on Claude Cowork with a concrete suggestion: pick one repetitive task you do every week, try Claude Cowork on it, and see what comes back. The Anthropic growth marketing lead acknowledged that the first few tasks might feel a little awkward, but said that after a few tries users quickly go from "how do I use this" to "what do I hand it next."